To read Claude Tag objects in Terraform, choose a data source by whether you want a list or a single item. Listing the channels set up in a workspace uses `anthropic_beta_claude_tag_slack_channels`, and listing your set-up workspaces uses `anthropic_beta_claude_tag_slack_workspaces`. Your organization's Bundles come from `anthropic_beta_claude_tag_bundles`, and a Bundle's targets (its attachments to channels or workspaces) from `anthropic_beta_claude_tag_bundle_targets`. Dropping the final `s` gives the single-item versions: `anthropic_beta_claude_tag_slack_channel`, `anthropic_beta_claude_tag_slack_workspace`, `anthropic_beta_claude_tag_bundle`, and `anthropic_beta_claude_tag_bundle_target`. All eight are part of the Anthropic provider and depend on the beta Claude Tag API for Claude Enterprise organizations.